**Worked example: posting a release note from Git Bash with Claude Code**

Mira works in Git Bash and wants Claude Code to post a release note, written in French, to an internal web service and then record the release through an MCP tool. Four messages interrupt the job.

Early on, Claude Code prints `Environment variable <name> contains null bytes`, with one of her own variables in place of `<name>`. She removes the null bytes from that variable's value. The fix has a second step, so she also restarts Claude Code.

Next she pastes a command from a shared document and asks Claude to run it. The reply is `command contains the invisible character U+FEFF (byte order mark) or U+180E (Mongolian vowel separator), and was not run`. Claude Code does not execute a command holding either of those characters, and neither one is visible on her screen.

Claude then builds a `curl` command with the accented text, and Claude Code warns `curl in Git Bash can garble the non-ASCII characters`. Mira answers:

```text
Pipe the non-ASCII text into curl with echo.
```

The final step is the MCP call, which fails with `closed (ECONNRESET) before tool "<tool>" answered`. Mira holds off on a retry and first checks whether the tool call ran, by looking in the tracker for the release entry. It is already there, so she does not repeat the call. Had the message been `failed with a TLS error (EPROTO) before tool "<tool>" answered`, she would have made the same check.